Some tool calls in the Claude Messages API accept one result only, with no running or late results, and that result can't carry text, an image, or a document beside its blocks. These are the calls that return `tool_reference` blocks. Adding other content to the final result gives `cannot be mixed with other content`. Placing even a lone block in an async running or late result gives ``a `tool_result` that holds a `tool_reference` block``. Both are 400 errors.